Conditions for adding plugins apply when the Claude Tag API (beta, Claude Enterprise only) is asked to put a plugin on a Bundle, which loads plugins for Claude in Slack. A plugin that doesn't meet them is refused. The API is also unable to add some removed plugins back, for example a plugin that's limited to a group of members. Removal may therefore be hard to undo, and an organization with restricted changes might not be able to add back any plugin it removed.